Priya has built custom video sessions with the Zoom Video SDK, where her code read audio directly. She is now writing a headless bot that joins ordinary Zoom meetings from a Linux server, and she wonders whether she can attach an audio listener as soon as the bot is in the room.

She cannot. The `meeting-sdk/linux` skill in the Zoom plugin, a partner-built plugin in Anthropic's knowledge-work-plugins GitHub repository, states that the Zoom Meeting SDK for Linux differs from the Video SDK here. It requires explicit permission to access raw data, meaning the PCM audio and YUV video streams. The bot must call `StartRawRecording()` first, and only afterward can it subscribe to audio or video:

```cpp
auto* record_ctrl = meeting_service->GetMeetingRecordingController();
if (record_ctrl->CanStartRawRecording() == SDKERR_SUCCESS) {
    record_ctrl->StartRawRecording();
    GetAudioRawdataHelper()->subscribe(new MyAudioDelegate());
}
```